**`output_config`: one shape for cURL, the `ant` CLI and Python**

`output_config` holds the raw schema for Claude structured outputs, which make Claude's response follow a JSON schema. It contains `format`, and `format` contains `type`, set to `"json_schema"`, and `schema`, the JSON schema object with its `type`, `properties`, `required` and `additionalProperties`. cURL, the `ant` CLI and the Python SDK all use this nesting.

```json
"output_config": {
  "format": {
    "type": "json_schema",
    "schema": {
      "type": "object",
      "properties": {"city": {"type": "string"}},
      "required": ["city"],
      "additionalProperties": false
    }
  }
}
```